**Side by side: prompt caching in the Messages API and in Managed Agents**

Both products can resume from a cached prompt prefix, the repeated opening part of a prompt, but they differ in activation, status and reach.

| | Messages API | Managed Agents |
| --- | --- | --- |
| Activation | Opt in with `cache_control`, at the top level of the request or on blocks | Always on |
| Status | Available | Beta |
| Models | All models | All models |
| Claude API | Listed | Listed |
| Claude Platform on AWS | Listed | Listed |
| Claude Models on Google Cloud (Anthropic managed) | Listed | Listed |
| Claude Models on Google Cloud (Google managed) | Listed | Not listed |
| Amazon Bedrock | Listed | Not listed |
| Amazon Bedrock (bedrock-runtime) | Listed | Not listed |
| Microsoft Foundry | Listed | Not listed |

Reading down the first column, a Messages API caller gets prompt caching on all seven platforms, provided the request asks for it with `cache_control`.

The second column is narrower. Caching in Managed Agents is in beta and appears for three platforms only. On the other four, the Messages API is the sole API listed for prompt caching. The two Google Cloud rows deserve care, since the Anthropic managed offering lists Managed Agents and the Google managed offering does not.

A Managed Agents developer has nothing to switch on. Entries use a 5-minute lifetime by default, and the session's usage shows the cache reads and cache writes that took place.